The client communication log in the Claude for Law School Clinics plugin (`legal-clinic`, from Anthropic's anthropics/claude-for-legal repository) is a running per-case record of contacts kept under `client-comms/`. According to that folder's README, it supports continuity at handoff, since an incoming student can read it and know the client's story without re-interviewing. The README also credits it with making patterns visible, and its example is that five voicemails unreturned over six weeks is a supervision flag.